**Q: I assumed `when` in the Claude Cookbook moderation rules lists what an ad must satisfy to pass. I wrote "disclaimer contains the helpline" there and now the good ads get blocked. What did I get wrong?**

The direction is reversed. In the rule language of "Content policy enforcement with Claude", `when` describes the violation. A rule that fires means the policy was breached, the same convention that linters and firewall rules follow, and traces read "fired because X". A required element therefore has to be written as a negation. The guide's synthetic helpline rule does it like this:

```json
"when": {
  "not": {"field": "disclaimer_text", "op": "regex", "value": "1-800-GAMBLER"}
}
```

That rule fires when the disclaimer text lacks the helpline, and it stays clear when the helpline is present.